# One `if` rule, one tool

An `if` rule on a Claude Code hook handler names a single tool, so a hook that covers several tools needs one handler per tool. On Windows, the matcher `"Bash|PowerShell"` activates the group for both the Bash and PowerShell tools, and two handlers share one script:

```json
{
  "matcher": "Bash|PowerShell",
  "hooks": [
    {
      "type": "command",
      "if": "Bash(rm *)",
      "command": "powershell.exe",
      "args": ["-NoProfile", "-ExecutionPolicy", "Bypass", "-File", "${CLAUDE_PROJECT_DIR}/.claude/hooks/block-rm.ps1"]
    },
    {
      "type": "command",
      "if": "PowerShell(Remove-Item *)",
      "command": "powershell.exe",
      "args": ["-NoProfile", "-ExecutionPolicy", "Bypass", "-File", "${CLAUDE_PROJECT_DIR}/.claude/hooks/block-rm.ps1"]
    }
  ]
}
```

The first handler narrows to Bash subcommands matching `rm *`, the second to PowerShell commands matching `Remove-Item *`.